A session that is created without complaint and then fails at run time is one symptom, seen in some workspaces, of Claude Managed Agents being unable to run sessions because Anthropic Human Review, the review of safety findings by Anthropic's team, is off. Switching to a workspace with the review on removes the limits. More usually the problem shows up earlier, as a 400 error on session creation or on a message, carrying the code `workspace_human_review_disabled`.